A plant that wants its morning production report on a regular cadence has to supply the trigger itself. One option is for someone simply to ask. Another is cron, systemd timers or Task Scheduler calling Claude headlessly with a prompt such as "run the morning production report for yesterday". Customers who run Claude Code can use its scheduling, if it is available to them. These three are listed by the Claude for Manufacturing plugin's scheduling document, which says the plugin does not care which is used and includes none.